Dana runs finance operations at a mid-sized furniture maker, and most of her purchasing records live in Zip. She spends much of her day working in Claude and wonders whether she can reach those records from the same conversation, without switching windows each time a colleague asks about an order.

The Claude Marketplace has a listing for this at claude.com/marketplace/plugins/zip. It describes Zip as "the AI for Procurement platform" and says that users can look up purchase requests, approvals, vendors, purchase orders and invoices in Zip directly from Claude. Those five kinds of record cover the questions Dana gets most often. To begin, she opens the Zip listing and uses its "Add to Claude" link, which opens in a new tab.